Status `400` with error `invalid_request_error` is the reply that the Workload Identity Federation endpoint `POST /v1/oauth/token` on Claude Platform gives to malformed input, in the standard API error shape. It covers three cases. The `federation_rule_id` is badly formed, so check the `fdrl_` ID. A required body field is missing. Or `workspace_id` is present but is neither a well-formed `wrkspc_...` ID nor the literal `default`, and the message then names the expected format.